**Stacked slash-skill invocations in Claude Code**

A stacked slash-skill invocation puts several skill commands one after another at the start of a prompt, ahead of the request itself:

```
/skill-a /skill-b do XYZ
```

Claude Code 2.1.199 changed these invocations so that all leading skills are loaded, up to a limit of 5. Earlier versions loaded just the first skill in the stack.